For a deliverable with clear quality criteria, such as product documentation that has to cover certain topics, a single pass may fall short. Claude Managed Agents can run a loop in which the session keeps iterating on the work while it is graded against a rubric. The application starts this loop by posting an event to `POST /v1/sessions/{id}/events`, and the event type that does so is `user.define_outcome`.